`content` has a fixed order in a non-streaming Claude API response under server-side fallback, the beta that passes refused requests to another model: the `fallback` blocks that mark handovers come first, and the fallback model's content follows. If the first model refused partway through, what it had written is omitted from the response, and the fallback model begins without it. The omitted output is still billed and still shows in `usage.iterations`. Requests that enable Resumable Messages follow different rules for which blocks stay in `content`.